Users of a grant-writing app report that a proposal's introduction appears twice, and always after the first model declined midway and another one finished the answer. The developer suspects a bug in the code that joins the responses.

The duplicate is expected with Resumable Messages, a beta feature of the Claude API (header `resumption-2026-10-08`). The model that takes over sees text from the refused output only when a tool result follows that text. Any other text it starts again after the `fallback` block, the content block marking the change of model. The refused introduction had no tool result after it, so the turn holds two copies: the earlier one before the `fallback` block and the new one after it.

The app should hide the earlier copy on screen while leaving it in `messages`.